**Q: People keep finding new uses for the AI we're piloting, and some of the ideas are really good. How do I keep us on schedule without shutting them down?**

A: Write them down for later. Anthropic's Enterprise AI Transformation Guide calls this problem scope creep, which threatens pilot timelines when teams discover additional applications mid-implementation. Its advice is to maintain discipline by documenting new ideas in a "next phase" backlog rather than expanding the current scope. According to the guide, this preserves the integrity of the pilot's timeline while ensuring that good ideas aren't lost.